**A quick terminal check against the Claude API**

Halfway through a demo rehearsal, Ines, a solutions consultant, notices that her agent tasks seem slow to start. She has an API key and an environment ID in her shell and wants the backlog figures right now, without writing a program.

One curl command to the Claude API's beta Get Queue Statistics endpoint does it:

```bash
curl https://api.anthropic.com/v1/environments/$ENVIRONMENT_ID/work/stats \
    -H 'anthropic-version: 2026-10-21' \
    -H 'anthropic-beta: managed-agents-2026-04-01' \
    -H "Authorization: Bearer $ANTHROPIC_API_KEY"
```

The environment ID goes in the path, the key travels as a bearer token in the `Authorization` header, and the other two headers set the API version and the Managed Agents beta. The JSON reply describes that environment's work queue, including `depth` for items waiting to be picked up and `pending` for items polled but not acknowledged.